**`pg_dump` for self-hosted Claude Managed Agents on Kubernetes**

`pg_dump` must be present on the machine that upgrades a Kubernetes deployment of self-hosted Claude Managed Agents. Its major version should equal that of the database server, which is 16 or later. A mismatch can make a restore fail. Confirm beforehand that `pg_dump` can connect to the database. In the default install, the password for that connection is stored in the `cma-server-db` Secret.